Six years is how long a recorded activity stays in retention, and 1 minute is the documented lag before a new one can be queried, although Security posture activities can exceed that lag. Both numbers describe the Activity Feed of the Compliance API on Claude Platform. A client gets the same timing whether it polls by time window or reads incrementally with a cursor.